A biotech founder sees token use climbing on a literature project. One agent posts a finding, a second posts a follow-up, the first replies, and the answer gets no closer.

Anthropic calls this a reactive loop and, in its April 10, 2026 post "Multi-agent coordination patterns," labels it the harder failure mode of shared state, the pattern where agents coordinate through a common store with no coordinator. The system keeps burning tokens on work that isn't converging. Because the problem is behavioral, it needs first-class termination conditions. The post offers three: a time budget, a convergence threshold (no new findings for N cycles), or a designated agent whose job is to decide when the store contains a sufficient answer.

Anthropic adds a warning: systems that treat termination as an afterthought tend to cycle indefinitely or stop arbitrarily when one agent's context fills.